An infrastructure engineer at a software consultancy runs a Claude apps gateway with proxy-only egress turned on. She now wants Claude Code usage metrics relayed to an internal OpenTelemetry collector, and her habit with internal hosts is to add them to the proxy bypass list.

That habit would undo her setup. In the Claude apps gateway, any `NO_PROXY` entry keeps proxy-only egress off, including a single entry for a telemetry collector. She leaves `NO_PROXY` without entries and allows the collector in the proxy instead. When `HTTPS_PROXY` is set, the gateway sends its telemetry exports through that proxy, so the proxy needs to let them through to the collector.

The destination goes under `telemetry.forward_to` in `gateway.yaml` as usual:

```yaml
telemetry:
  forward_to:
    - url: https://otel-collector.internal.example.com
```

Here the host to allow in the proxy is `otel-collector.internal.example.com`.